With the key policy saved locally as `key-policy.json`, an AWS CLI user can create the AWS KMS key for Claude's customer-managed encryption keys (CMEK) and apply that policy in the same call. Substitute the key's region for `<REGION>` first.

```bash
aws kms create-key --region <REGION> --description "Anthropic CMEK" --key-usage ENCRYPT_DECRYPT --policy file://key-policy.json
```

Whoever adds the key in Claude will ask for its ARN, found in the output under `KeyMetadata.Arn`.